`passively-stop-share` is the Zoom Video SDK for Web event that fires when the local user is forced to stop screen sharing, and its payload is a `PassiveStopShareReason` enum value. The screen share guide in the Zoom plugin (anthropics/knowledge-work-plugins repository) tells apps to handle it, since the host may force a user's share to end. Its React example listens for the event and resets the component's sharing state:

```typescript
const handlePassiveStop = () => {
  setIsSharing(false);
};

client.on('passively-stop-share', handlePassiveStop);
```